Before retiring a server, an engineer at a food delivery company fills in a table of which certificate authority (CA) each deployment of its Claude link relies on. Three rows are awkward: a second Docker Compose host with copied certificates, a cluster halfway through swapping CAs, and a deployment whose fingerprint command prints nothing.

Claude Enterprise MCP tunnels cover each case when you record CA fingerprints ahead of removing an install.

An added host uses its first host's CA, so record each fingerprint of the first host whose certificate it uses. For an install partway through a CA replacement, record the old CA's fingerprint from your records and also any new one that the command prints. Finally, record a CA that is still served by an install that prints nothing, or still served after a return to the old CA.